A medical writer drafting a protocol has finished the adverse event tables and wants to know which statistical topics come next, and in what order. The clinical-trial-protocol skill in Anthropic's life-sciences repository settles this in Step 4, Clinical Protocol Operations and Statistics. Within Section 9.4 Statistical Analyses, the safety analyses are 9.4.4, and the subsections after them run in this order:

- 9.4.5 Baseline Descriptive Statistics
- 9.4.6 Planned Interim Analyses
- 9.4.7 Sub-Group Analyses
- 9.4.8 Tabulation of Individual Participant Data
- 9.4.9 Exploratory Analyses
- 9.4.10 Missing Data Handling

The writer's next task is therefore the table of baseline characteristics, followed by the plan for looking at data during the trial. The treatment of missing data comes after the exploratory analyses.